**A budget line for the key**

Next quarter's cost sheet for a library-catalog chatbot lists hosting, search and Claude usage. The team also intends to guard its stored Claude data with a key it controls, and the developer filling in the sheet needs to know where that key would live and whether it adds an expense.

On Claude Platform this is done with customer-managed encryption keys (CMEK). The key lives in one of three key management services: AWS KMS, Google Cloud KMS, or Azure Key Vault. The provider that hosts it might charge for it, so the sheet should have a line for that provider's key pricing. Whichever service the team picks, the key never leaves it, and Anthropic calls the service to wrap or unwrap the data keys that encrypt the stored data.